Sales reps using a live call-coaching tool like the answers from Claude Fable 5.2, but long suggestions finish after the moment has passed. The developer has been trimming prompts and would rather pay for quicker text.

Fast mode is the fit. It launched for Claude Fable 5.2 and Claude Mythos 5.2 on November 9, 2026, with output up to 2.5x faster at premium pricing, in Messages API requests. The platforms were the Claude API, Claude Models on Google Cloud (Anthropic managed), Claude Models on Google Cloud (Google managed), and Microsoft Foundry. On Microsoft Foundry it came as a separate deployment, so a team hosted there needs that deployment in addition to any existing one. The 2.5x figure was an upper bound, and the higher price belongs in the tool's cost estimate.